**Outgrowing the notebook for prompt engineering**

Prompt engineering for Claude can start well in a Jupyter Notebook. As the data expands and the number of prompts climbs, though, tooling that can scale along with the project becomes important. The Claude Cookbook's summarization guide makes this point before it turns to evaluating summaries, and the tool it adopts for that purpose is an open source toolkit for LLM evaluation called Promptfoo.